**Q: How does the Code Modernization plugin capture the business logic buried in old code, and what happens if it gets a rule wrong?**

The command `modernize-extract-rules <name>` in this Claude Code plugin writes the business rules as testable cards in Given/When/Then form. Each card carries `file:line` citations, and a second agent re-checks each one.

A person handles the doubtful ones next. In `modernize-review <name>`, you confirm or correct the rules that look wrong, and your answers reach both the plan and the build. If the plugin's live pane is on, `/modernize-review-pane` does the same review one card at a time.